A procurement analyst at a health plan is writing selection criteria for the language model behind a member-facing assistant and wants language from someone who has shipped one. Jason Dehler, Healthcare practice lead at the engineering firm Blank Metal, helped build Wonda, Wondr Health's AI coach that runs on Claude through Amazon Bedrock. His requirement for that project was: "You need a model you can trust to stay in bounds, respond with clinical accuracy, and escalate appropriately if something goes wrong." The statement holds three criteria the analyst can list separately: the model stays within its assigned scope, its answers are clinically accurate, and it escalates when something goes wrong. Dehler framed the standard by saying that in healthcare, "you're not running experiments on users."